**Q: So for styling in the riv2025-long-horizon-coding-agent-demo build plan, I should give hex codes and pixel sizes instead of saying "make it modern"?**

Yes, that is the advice under `aesthetic_guidelines` in `BUILD_PLAN_TEMPLATE.md` of `anthropics/riv2025-long-horizon-coding-agent-demo`. The template says to be specific with hex values and pixel sizes because the demo's agent follows exact specifications better than vague descriptions like "modern" or "clean". The visual design system it asks for covers the color palette (primary, background, text and status colors with hex values), typography (font families, sizes, line heights), the spacing scale, and border radii and shadows. It also covers component styling (buttons, inputs, cards, modals, badges), animation and transition guidelines, icon style, and accessibility requirements, namely contrast ratios, keyboard navigation and ARIA.